**I'm new to hosting a marketplace. If I run the validator at the top level, does it check my plugins too or just the catalog file?**

Both, for plugins stored locally. From your Claude Code marketplace directory, run:

```shell
claude plugin validate .
```

It checks the marketplace file, `.claude-plugin/marketplace.json`, and also validates every entry whose `source` is a local path. Problems found in an entry's own manifest use the same messages you'd get from validating a plugin directly, prefixed with `plugins[N] plugin.json →`, where `N` is the entry's index. A line starting `plugins[1] plugin.json → json: ...` therefore concerns that entry's `plugin.json`. The command also warns when an entry's `version` differs from the one in the plugin's manifest.